A developer named Ingrid wants to send a test message to the finance assistant in the copilot-kit-ag-ui demo, part of Anthropic's claude-quickstarts repository, without opening the chat page in a browser. She needs the address and the shape of the request.

The demo's `verify` skill shows both. A run is started with a POST to the run route of the agent whose id is `financial-assistant`, here on port 8799, where the skill's stub setup listens:

```
POST :8799/api/copilotkit/agent/financial-assistant/run
```

The request carries an AG-UI body, the JSON that goes to the server's AG-UI adapter:

```json
{"threadId":"t1","runId":"r1","messages":[{"id":"m1","role":"user","content":"hi"}],"state":{},"tools":[],"context":[],"forwardedProps":{}}
```

Its fields are `threadId`, `runId`, `messages`, `state`, `tools`, `context` and `forwardedProps`, and each message has an `id`, a `role` and `content`. In this example, `state` and `forwardedProps` are empty objects, while `tools` and `context` are empty arrays.